Claude Fable 5.2, run alone at effort levels from `low` to `high`, was compared with two other setups on Anthropic's internal defect-search benchmark. Against Claude Opus 5.5 alone at `high`, it scored 1.6 to 5.9 points higher and cost 1.5 to 2.4 times as much. Against the configuration with Claude Sonnet 5.5 subagents, its lead was 3.2 to 7.5 points, at 2.2 to 3.4 times the cost.